Lena builds an add-on that counts turns, and after an update her counts jumped and two of her tests failed. She needs to know what moved.

Claude Code 2.1.299 made three changes for mod authors. The `turn.start` mod hook now also hears the turns of subagents and teammates, not only the main loop's. They are told apart by `e.agentId`, which is absent on the main loop, so Lena can count only events that lack it.

In `claude plugin test`, each mod's Box or Text root in a `ui.render` tree now carries a marker naming the mod, and exact-tree assertions must include it:

```
part: { plugin }
```

The test command also fails a call to a mod's served `$` method that has not answered within ten seconds, as a session does. A slow method in her mod would now show up as a failed call.